Asking Claude to remember something can result in a note written into the user's own personal journal. This happens when Claude is connected through the connector for solstone, an open-source personal journal platform: the request to remember leads Claude to save the item as a note, and that note lands in the user's solstone journal.